`client.post`, along with `client.get`, `client.put`, `client.patch` and `client.delete`, needs review in a 0.x to 1.x upgrade of the `anthropic` Python SDK whenever its `body=` value is `bytes`. The bytes can arrive in three forms:

```python
body=b"..."          # a bytes literal
body=text.encode()   # an .encode() result
body=payload         # a variable holding bytes
```

The type of the value is what selects a call for review, so a variable has to be traced to see what it holds.